**Q: Our Azure resource has two user-assigned managed identities plus a system-assigned one. It gets an Entra token fine, but the Claude API federation rule won't match. What's going on?**

Your token request probably doesn't name an identity. With more than one user-assigned managed identity on a resource, add `client_id=<IDENTITY_CLIENT_ID>` to the request to pick one. Azure recommends always including it.

Leaving it out has two possible outcomes. When a system-assigned identity is enabled, as in your case, the request silently falls back to it. The token then fails the `oid` (object ID) match in your Anthropic federation rule, which checks token claims during Workload Identity Federation. When no system-assigned identity is enabled, the token request fails outright as soon as a second user-assigned identity is attached.